`apiKeyHelper` is the Claude Code settings key that names a command for fetching an LLM gateway credential, where the gateway is your organization's proxy to the model provider. On Bash or Zsh, write a script that prints only the credential and make it executable. This example reads from a vault:

```bash
#!/bin/bash
vault kv get -field=api_key secret/llm-gateway/claude-code
```

Then reference the script's path in `~/.claude/settings.json`:

```json
{
  "apiKeyHelper": "~/bin/get-gateway-key.sh"
}
```